Evaluating a marketing design from Claude Design takes two checks, done in order and before the design is exported or shared. First, compare each quote, number and line with the file it came from, word for word. Second, read Claude's list of its own wording, and either get those words approved or replace them. When something is wrong, tell Claude in the same chat where the design was made and ask it to correct the design. The reason for checking early is that a posted graphic is hard to correct.